**Setting up and clearing out a Mailtrap sandbox**

Projects and inboxes in Mailtrap's sandbox, its environment for testing email, can be managed by an AI assistant through the Mailtrap plugin for Claude, a Model Context Protocol (MCP) server. An inbox can be created, fetched, updated, deleted or cleaned, with `create-sandbox-inbox`, `get-sandbox-inbox`, `update-sandbox-inbox`, `delete-sandbox-inbox` and `clean-sandbox-inbox`. For projects the operations are listing, creating and deleting, and the matching tools are `list-sandbox-projects`, `create-sandbox-project` and `delete-sandbox-project`.